Reverse engineers using a desktop assistant ask dozens of questions about one 200,000-token disassembly listing, and the app resends the whole listing each time. On Claude Mythos 5.2, at $8 per million tokens (MTok) of input, that is $1.60 per question.

Prompt caching fits here: the repeated text is written to a cache, and later requests read it at a lower rate. Claude Mythos 5.2, available only to verified organizations, has three caching prices:

| Operation | Price | For 200,000 tokens |
| :-- | :-- | :-- |
| 5-minute cache write | $10 / MTok | $2.00 |
| 1-hour cache write | $16 / MTok | $3.20 |
| Cache read | $0.20 / MTok | $0.04 |

Both writes cost more than ordinary input, so the saving comes from the reads. These figures are specific to this model's price list, because cache read rates differ across Claude models.